**A complete curl request with adaptive thinking**

*No SDK here, just curl. What does a full Claude API call with adaptive thinking look like? I keep putting `effort` inside `thinking`.*

The two settings sit in separate objects: `display` belongs inside `thinking`, next to `type`, while `effort` belongs inside `output_config`. Send the body to `https://api.anthropic.com/v1/messages` with three headers, `Content-Type`, `x-api-key` and `anthropic-version`. This example calls Claude Opus 5.6 with a summarized thinking display and `high` effort:

```bash
curl https://api.anthropic.com/v1/messages \
  -H "Content-Type: application/json" \
  -H "x-api-key: $ANTHROPIC_API_KEY" \
  -H "anthropic-version: 2026-10-21" \
  -d '{
    "model": "claude-opus-5-6",
    "max_tokens": 16000,
    "thinking": {"type": "adaptive", "display": "summarized"},
    "output_config": {"effort": "high"},
    "messages": [{"role": "user", "content": "What is 27 * 453?"}]
  }'
```

Export your key as `ANTHROPIC_API_KEY` before running it.